**Format of a Connectors Directory listing address?**

*Designer finished a "Connect to Claude" button for our dashboard. I need the href.*

Point it at your connector's listing URL in Claude's directory, which follows this pattern:

```text
https://claude.ai/directory/connectors/SLUG
```

Swap `SLUG` for the slug of your own listing. A listing whose slug is `acme-notes`, for example, would have the URL `https://claude.ai/directory/connectors/acme-notes`.

The recommended place for the button is the page that follows sign-in to your product. It's needed there because signing in to your product, including through the beta option to sign in with Claude, doesn't add your connector to Claude for that person.